**Design walkthrough: an IDE assistant that raises effort partway through a session**

Consider an assistant built on Claude Sonnet 5.5 that edits code with tools. A session often opens with clear requests, such as renaming a function, and later turns into a long debugging job. Effort, the Claude API control for token spending, can follow that shift.

**Levels.** For agentic coding and multistep tool use, Claude Sonnet 5.5 should start at `medium` on well-specified tasks and move to `high` on harder or longer ones. The assistant sets `max_tokens` to 128,000, the model's maximum, and streams each response, as advised for agentic coding.

**Switching.** When debugging begins, the assistant sends a per-message `output_config` with the higher level. Claude Sonnet 5.5 supports this on supported platforms, and the prompt cache survives the change.

**Thinking mode.** The team considered `thinking: {"type": "between_tools"}`, which has the model respond without thinking first, to speed up the early turns. It was rejected because a per-message `output_config.effort` at a different level returns a 400 error in that mode. Per-turn variation needs adaptive thinking, the default.

**Interface consequences.** Effort affects tool calls as well as the text that accompanies them, so the activity panel must handle two styles of output:

- At lower levels, Claude Sonnet 5.5 tends to act without a preamble, make fewer calls, pack several operations into one call and confirm completion in a few words.
- At higher levels, it might describe its plan first, call tools more often, summarize its changes in detail and comment its code more comprehensively.

These are tendencies, so the panel treats plans and summaries as optional content.